Marcus tried warming Claude's prompt cache in his Python app, but he awaited the warm-up call straight away, so the program stalled before it could collect the user's question. He needs that call running in the background and finished before the real request leaves.

The Claude Cookbook's speculative prompt caching recipe does this with `AsyncAnthropic` and `asyncio`. `create_task` starts warming without blocking, and `await cache_task` after submission ensures warming is complete. Here `initial_message` is the large context marked with `cache_control`:

```python
import asyncio
from anthropic import AsyncAnthropic

client = AsyncAnthropic()

async def sample_one_token(client, messages):
    await client.messages.create(
        messages=messages,
        model="claude-sonnet-5-5",
        max_tokens=1,
    )

cache_task = asyncio.create_task(sample_one_token(client, [initial_message]))
# ... user types and submits ...
await cache_task
```

The real request goes out after that last line, using the same context as the warm-up.